**Porting to Managed Agents: can I keep thinking turned off?**

*My Messages API code sends `thinking: {"type": "disabled"}` to keep things quick. I'm moving this workload to Managed Agents and expected to carry that over.*

That expectation doesn't hold, because adaptive thinking is always on in Managed Agents. The Messages API is different: there it is on by default, and `thinking: {"type": "disabled"}` turns it off on models that accept that value.

Always on doesn't mean that every step gets long reasoning. Adaptive thinking means Claude determines for each request whether to think and for how long, so hard requests get the reasoning they need and routine ones stay fast. That suits agent work, where the need for reasoning changes from one step to the next.